Reviewing comments one after another in Claude Docs is done with the arrow keys, Down for next and Up for previous, once focus is on a comment beside the text. Getting focus there takes Escape to exit the text, followed by Tab until the comments are reached; their position is right before the text. The focused comment opens with Space on either platform, with Enter on Windows, or with Return on Mac.